**Can I stop Claude for Office from running at all on certain files, or can I only trim individual features?**

You can do both with `access_policies`, the add-in's JSON list of allow/deny statements. The `addin.access` action is the kill switch: it decides whether the add-in runs at all on an open document, and it is keyed off that document's Microsoft Purview sensitivity label or its file path. For a lighter touch, every other feature can also be scoped to the open document, using a resource of type `open_file`. A `deny` on such a feature turns it off while a matching document is open. `skills.authoring` is one action you could scope this way.